When a user asks about home prices, price per square foot, supply, listings or comparables in the United States, one Claude marketplace skill names those topics in its description as occasions to use it. Its stated job is answering questions on U.S. real estate markets and demographics through the Fragua Data USA connector. That skill is fragua-data-usa, part of the Fragua Data USA plugin.